**Customer-held storage, keys and logs**

Setting access policies, configuring audit logging and encrypting safety data with one's own keys are all in the customer's hands under Enterprise Frontier Safeguards (EFS) from Anthropic. Inputs and outputs land in storage the customer brings, and they are deleted promptly after that write, leaving no copy with Anthropic or with the cloud provider. This holds only after EFS is live with the customer's own bucket. Anthropic names this commitment the zero data retention guarantee.